**I've never contributed to this project before. How do I get a working copy of Claude Code Base Action on my machine so I can start making changes?**

Setup for Claude Code Base Action, the GitHub Action that runs Claude Code in your workflows, takes three steps. Begin by forking the repository on GitHub and cloning your fork. Next, install the dependencies with Bun. Last, export your Anthropic API key as an environment variable.

```bash
git clone https://github.com/your-username/claude-code-base-action.git
cd claude-code-base-action
bun install
export ANTHROPIC_API_KEY="your-api-key-here"
```

In those commands, `your-username` stands for the GitHub account that holds your fork, and `your-api-key-here` stands for your own key.